**Q: I broke my Claude federation setup three different ways as a test and got an identical error each time. Is that a bug?**

It's deliberate. When Workload Identity Federation denies an assertion (the JWT you send to `POST /v1/oauth/token`), the response is always a `401` `authentication_error` reading `Authentication failed`, whichever check failed. Distinct errors would let a caller probe how a rule is configured.

The deny reason is recorded on the authentication history page in the Claude Console, so start there: https://platform.claude.com/keys/workload-identity?tab=history. Recent attempts show the issuer and rule that Anthropic evaluated, the JWT claims it inspected, and the validation step that failed. That usually removes the need to decode the token yourself.